**Q: Am I right that `/kb-article` in Anthropic's customer-support plugin has Claude work out what kind of article fits before it writes anything?**

Yes. Choosing the article type is part of the skill's first step, "Understand the Source Material." Claude is told to pick the best fit among five types: how-to, troubleshooting, FAQ, known issue, or reference. In the same step, the skill has Claude parse the input for four other things: what the problem was (the original issue, question, or error), what the solution was (the resolution, workaround, or answer), who it affects (by user type, plan level, or configuration), and how common it is (a one-off or a recurring issue). Drafting the knowledge base article comes afterward, in step two, using the template for the chosen type.